**Q: Does the effort setting matter when I have Claude build a program planning workbook? I assumed it was irrelevant for spreadsheets.**

It matters for this kind of task. The effort level is a setting in Claude's model menu, and choosing a higher one helps Claude produce more sophisticated program frameworks. The gain comes from the thinking that happens before the workbook is built: Claude plans the structure, considers the challenges of implementing the program, and tests whether the logical connections hold. For a program design toolkit, meaning a workbook that brings together pieces such as a logic model, an evaluation framework and resource planning, select the higher effort level before you send the request.